For Claude to see earlier turns of a chat, the application has to resend them with every call. It appends Claude's last reply, the response's `content`, to the `messages` list under the `assistant` role, follows it with the new `user` message, and submits the complete history. This pattern is needed because, by default, the Messages API is stateless and doesn't keep the conversation between requests.